An operations engineer at a logistics company, Wen, charts response times for a route-planning assistant built on Claude. She would like to group the chart by where each request was actually processed, and so far she has been guessing from the location of her own servers.

The beta Messages API (`POST /v1/messages`) reports this directly. The `usage` object of a response has an `inference_geo` field, which names the geographic region where inference was performed for that request. Its type is string or null, so her logging code has to accept a missing region.

In Python, with the response parsed from JSON into a dictionary:

```python
region = response["usage"].get("inference_geo") or "unknown"
```

The value describes a single request, so Wen stores it next to each timing measurement and groups the chart on that column.